**Narrowing plugin usage to a group and two products**

An administrator may want plugin usage for one RBAC group in either Claude Code or Cowork. On the Claude API's Get Plugin Usage endpoint, two conditions on the same dimension combine as OR, while conditions on different dimensions combine as AND. Up to 100 `dimension:value` conditions are allowed, on `user_id`, `rbac_group_id`, `product` or `plugin_name`, and an unsupported dimension gets a 400 response. Each condition is sent in the repeatable `filter[]` parameter.

```
GET /v1/organizations/analytics/plugins?date=2026-03-02&filter[]=product:claude_code&filter[]=product:cowork&filter[]=rbac_group_id:{id}
```